# How to change a Claude Code setting from the prompt

Claude Code offers two routes through the `/config` command: a one-line assignment and an interactive menu.

**Use the one-line form when you know the key.** Version 2.1.181 (June 17, 2026) added the `/config key=value` syntax, which sets any setting straight from the prompt:

```
/config thinking=false
```

The syntax was released as working in interactive sessions, in print mode (`-p`) and in Remote Control.

**Look up the key if you don't know it.** Version 2.1.183 (June 19, 2026) added a help flag that lists every available shorthand key for that syntax:

```
/config --help
```

**Use the menu when you want to browse.** The 2.1.183 release also changed how the `/config` toggles respond to the keyboard. Enter and Space both change the selected setting. Esc saves your changes and closes the menu; before this release it reverted them. If you toggle something by mistake, switch it back before pressing Esc.

**Pin a language for session titles if you need one.** Starting with 2.1.176 (June 12, 2026), Claude Code generated session titles in the language of the conversation. The `language` setting pins one specific language instead.

**Check your configuration afterwards.** Version 2.1.183 removed the "setup issues" line that used to appear under the logo at startup, so a clean start screen does not show that the configuration is sound. Run `/doctor` to see configuration issues, or use `--debug`.

To confirm which of these behaviors your installation includes, run `claude --version`.